Structured outputs, which let a JSON schema describe Claude's output, are supported on fourteen models in addition to the Claude 4-series ones:

* Fable: `claude-fable-5-2`, `claude-fable-5-1`, `claude-fable-5`
* Mythos: `claude-mythos-5-2`, `claude-mythos-5-1`, `claude-mythos-5`, `claude-mythos-preview`
* Opus: `claude-opus-5-6`, `claude-opus-5-5`, `claude-opus-5`
* Sonnet: `claude-sonnet-5-6`, `claude-sonnet-5-5`, `claude-sonnet-5`
* Haiku: `claude-haiku-5-5`

Support isn't identical across models, since some rules and limits differ on Claude 5.5 and earlier models.